A student teacher preparing a fifth-grade reading lesson has several questions to ask about a passage, and she would like a reminder of which evidence a good response points to. Anthropic's `k12-lesson-plan-creation` skill, in the GitHub repository anthropics/k12-teacher-skills, leaves room for that reminder. Its English language arts mapping for `lesson.json` registers each text-dependent question or writing task under its own numbered key, `shared.q1` through `shared.qN`, in this shape:

```
{student: <prompt>, teacher?: <what a strong answer cites>}
```

The `student` field holds the prompt. The `teacher` field, marked with a question mark because it is optional, says what a strong answer cites. A lesson with three questions and one writing task would use `shared.q1` through `shared.q4`, and any of them may omit the teacher note.